**`mcpAppWidgetsEnabled` and Brave image search**

`mcpAppWidgetsEnabled`, labeled **Interactive content**, switches on image search in Claude Desktop on third-party (3P). With the key set to `true`, version 20.10192.0 or later, and the built-in `websearch` server's `provider` set to `brave`, Claude can look for images on the web and display them in its answers in the Claude tab. Image search is off by default. The same key also enables ready-made cards, and records of Claude's responses leave those cards out.

```json
"mcpAppWidgetsEnabled": true
```